Eighty agent proposals sit in a telecom innovation lead's spreadsheet, and he can staff only a few. That volume matches what Anthropic's forward deployed engineering (FDE) team reports in "How Anthropic's engineers turn ideas into AI agents" (December 7, 2026): most enterprises it works with have tens to hundreds of proposed agentic use cases. The team's first job is to narrow the backlog to those that are high value and ready to build. Each use case goes through two checkpoints. Checkpoint 1 asks whether it is agent-shaped, through both a technical and a commercial lens. Checkpoint 2 asks whether it is ready to build. The two answers sort it into one of four buckets: Build, Delay, Redirect or Backlog. One bucket advances the use case to the next phase, Discover and design, and Build is the route for a candidate that passes both checkpoints.